**Identifying the state of Claude Code team memory around an update**

An update to Claude Code team memory can be described by a checksum on each side of the change and by a version number. The state afterward is captured by the store's version number in `version` and by the checksum in `new_checksum`. The state beforehand is captured in `previous_checksum`, which is null if no team memory existed yet. All three are optional on the Claude Compliance API activity `claude_code_team_memory_updated`, returned by `GET /v1/compliance/activities`.